A solo developer selling a website accessibility checker writes in Python. She has decided that Claude should plan each site review around roughly 64,000 tokens, and she needs the exact request that says so.

A task budget expresses this. It is an advisory token allowance for the full agentic loop, currently in beta. Two additions turn it on: a `task_budget` object inside `output_config`, and the beta header `task-budgets-2026-03-13`, passed through `betas` in the Python SDK. The example below streams from `claude-opus-5-6` and collects the finished message with `get_final_message()`.

```python
client = anthropic.Anthropic()

with client.beta.messages.stream(
    model="claude-opus-5-6",
    max_tokens=128000,
    output_config={
        "effort": "high",
        "task_budget": {"type": "tokens", "total": 64000},
    },
    messages=[
        {"role": "user", "content": "Review these page templates for accessibility problems."}
    ],
    betas=["task-budgets-2026-03-13"],
) as stream:
    response = stream.get_final_message()

print(response.usage)
```